**Closing a connector's last tab in Claude's side panel**

Claude's side panel, the area beside the conversation on the web and in Claude Desktop, can show MCP App views as tabs. A user who closes the final remaining tab from one connector has, for Claude, closed that connector's view, just as if they had closed the panel while it showed the view. For that conversation, the connector's views remain inline. A page reload, or opening one of the connector's views through the expand button, ends that state. The affected setting is `preferredDisplayMode`, the server's request to open a view in the panel automatically.